Dev edits his organization's plugin catalog for Claude Code by hand. After adding rules for when each plugin should be recommended, he has been publishing first and waiting for someone to report a problem.

He can check before publishing. The `claude plugin validate` command, run in the shell against the marketplace directory, examines each plugin's `relevance` block, the part of a `marketplace.json` entry that defines suggestion signals:

```bash
claude plugin validate ./my-marketplace
```

Every error or warning is printed with the path of the field involved, so Dev knows where to look. The output closes with one of three results: `Validation passed`, `Validation passed with warnings`, or `Validation failed`. The check matters because a recognized field that exceeds its limit invalidates the whole plugin entry, leaving users unable to install that plugin from the marketplace until it's fixed.